Converting a picture, a sound or a text file, and learning how any conversion goes in the Convertfile app, are the two jobs of one plugin in the Claude marketplace. That plugin is Convertfile. Its developer appears on the listing under the name "system operator", in the line "Made by system operator".